`client.beta.organization.analytics.cost.list` is the Python SDK method for the cost endpoint of the Usage and Cost Analytics API. To get month-to-date spend for each Claude Enterprise member, set `starting_at` to the first moment of the month, filter to `user_actor`, and group by `actor`:

```python
client = anthropic.Anthropic()

cost_rows = client.beta.organization.analytics.cost.list(
    starting_at="2026-06-01T00:00:00Z",
    actor_types=["user_actor"],
    group_by=["actor"],
    limit=1000,
)
```

The result has one row per member. By default the rows are ordered with the highest spend first.